Tomás, a backend engineer at a bike rental startup, has been asked to mock up a new booking sequence because the team has no designer this month. Looking at the Superdesign plugin in the Claude marketplace, he wonders what it actually contains and whether a multi-step sequence counts as something it handles.

Under "What's included", the plugin's listing shows a skill named `superdesign`. According to its description, the skill designs or redesigns frontend UI, presentations, and graphics on the Superdesign canvas, "with a choice of leading AI models." The description also says when it applies: whenever the user wants to design things such as a page, feature, flow, or slide deck. A booking sequence is a flow, so Tomás's task matches one of the named cases. A single pricing page or a deck for the next team review would match as well.